**Q: Since Claude for Manufacturing insists on computed numbers, I take it a skill will estimate any unreadable value to complete the table and then correct our data to match?**

Neither part is right. The `shared/computed-figures.md` file in Anthropic's Claude for Manufacturing plugin lists what its rule does not change. A figure that cannot be read is still reported unreadable. The figures block, the code-produced table of reported figures, carries a row for it with the reason and never a guess. As for changing data, the file says "Computing a figure is not applying a fix," and anything that changes data still needs the user's approval. That matches the plugin's README, which says every skill that would change something pauses first.